**Worked example: an update refused by the beta Workspaces API**

An administrator using the Claude platform's beta organization API wants to change the storage setting of an existing Workspace. One path serves for both reading and updating it:

```
GET  /v1/organizations/workspaces/{workspace_id}
POST /v1/organizations/workspaces/{workspace_id}
```

The `GET` retrieves the Workspace, which in this example has `inference_data_privacy.human_review` enabled. The administrator then sends the `POST` to set `inference_data_privacy.safeguards_storage` to External Storage and leaves `human_review` out.

Changes of this kind are described by `BetaInferenceDataPrivacyUpdateParam`, which covers where retained inference data and transcript copies go and whether Anthropic's human review applies. Its members cannot be null, and any member that is omitted keeps its current value. Human review would therefore remain enabled alongside External Storage.

The API answers with HTTP 400 and `error_code: "human_review_on_with_external_storage"`. The reason is that Anthropic doesn't offer human review of data held in a customer's own storage. To clear this error, the administrator either sets `safeguards_storage` to `internal` or sets `human_review` to `disabled`.

Suppose the administrator chooses to change `human_review`, and another request alters the Workspace in the meantime. The API can then return HTTP 409 with details of type `BetaWorkspaceChangedConcurrentlyErrorDetails`:

```json
{
  "error_code": "workspace_changed_concurrently",
  "field": "inference_data_privacy.human_review"
}
```

Here `field` names the request field whose change was refused. The value shown is the documented one, and other values may be returned.